**`CLAUDE_CODE_DISABLE_CFC_PROMPT` in VS Code**

`CLAUDE_CODE_DISABLE_CFC_PROMPT` gained an additional effect in VS Code with Claude Code 2.1.314. It now also stops the extension from adding the Claude in Chrome instructions to a session's messages. The browser tools are not removed by this and stay available in the session.

```
CLAUDE_CODE_DISABLE_CFC_PROMPT
```